# The internal-investigation skill in Anthropic's Employment Counsel plugin

Anthropic's claude-for-legal repository on GitHub contains a plugin called employment-legal, also titled the Employment Counsel plugin. One of its skills, `internal-investigation`, is a shared reference framework for running an internal investigation from intake through the final memo. It covers six activities: keeping a privileged investigation log, processing documents with needle-finding (pulling out the items that matter from a large set), tracking source coverage, answering questions against the log, drafting the memo, and writing summaries for particular audiences.

The design starts from a claim that internal investigations fail in two ways. A *coverage gap* is a source that was never gathered. A *synthesis gap* is evidence that was gathered but never connected. The skill answers both by recording what has and hasn't been collected, by working through document dumps to surface what matters without burying the attorney, and by maintaining a structured log that can become a privileged memo at any point.

Users do not call this skill themselves. Its frontmatter includes these lines:

```yaml
name: internal-investigation
user-invocable: false
```

Five commands load it instead: /investigation-open, /investigation-add, /investigation-query, /investigation-memo and /investigation-summary.

The skill draws on the plugin's configuration file, `~/.claude/plugins/config/claude-for-legal/employment-legal/CLAUDE.md`. From that file it reads the escalation table and any investigation protocols noted there. It also takes the work-product header found under `## Outputs`, which differs by user role, and places it at the top of every file, log, memo and summary it produces.